A team behind a board-game rules explainer has standardized on one Claude model and does not want to evaluate another. They still want the model to stop partway through long answers and get a separate planning pass.

The advisor tool, in beta under the header `advisor-tool-2026-03-01`, has an executor (the request's top-level `model`) consult an advisor (the `model` in the tool definition). Both can be the same model. For a Claude Sonnet 5.6 executor, the Python tool definition is:

```python
tools = [
    {
        "type": "advisor_20260301",
        "name": "advisor",
        "model": "claude-sonnet-5-6",
    }
]
```

Claude Opus 4.6 advised by `claude-opus-4-6` is valid in the same way. Self-pairing is accepted for every executor in the compatibility lists with one exception: Claude Haiku 4.5 cannot advise itself and needs a different advisor.